**Does the Human Design plugin cover this project? A decision guide**

The questions below match a project against what the Claude plugin marketplace listing for Human Design says the plugin does.

*Is the goal an interface that looks made by a person for the product?* That is the plugin's stated purpose. The listing sets it against interfaces that look generated.

*What kind of interface is being built?* The listing's headline says that Human Design covers sites, web apps, desktop, iOS, Android and stores. A marketing site, a web app, a desktop app, an iPhone or Android app and an online store all fall within that list.

*Is design alone wanted, or design and construction?* The plugin includes a single skill, named `human-design`, and the skill's description opens with "Design and build interfaces". Both activities are part of what it claims to do.

*Where should the visual identity come from?* According to its description, the `human-design` skill derives a design identity from the subject. A project whose look is meant to grow out of its own subject matches that approach.

*How is the plugin obtained?* Its page at claude.com/marketplace/plugins/human-design carries an "Add to Claude" link, and the "What's included" list on that page shows the `human-design` skill as its only item.